Sitting at his laptop with Claude open in a browser, Kwame, a wedding photographer on the Pro plan, wants to change whether his chats go toward improving the model. He needs the exact clicks.

The control is the model improvement setting, labeled "Help Improve Claude", in consumer accounts such as Claude Free, Pro and Max. On desktop or in a browser, the steps are:

1. Select your name from the settings menu and click the drop-down button.
2. Select Settings.
3. Select Privacy.
4. Under "Help Improve Claude", click the button to toggle it off or on.

Turning it off keeps new and stored chats and coding sessions out of future training runs. It does not affect training already started or models already trained, and conversations flagged by Anthropic's safety classifiers may still be used for trust and safety purposes.